**Tight egress rules and tool-call tracing**

*Before we lock down the firewall on our Claude Managed Agents self-hosted sandboxes: our main app already sets up OpenTelemetry. Is that enough to trace the agent's tool calls from the TypeScript worker?*

No, two things have to be true on the sandbox side. First, a tracer provider must be registered in the process that runs the SDK environment worker, because that process emits the tool spans; a provider in your main app's separate process doesn't count. Second, the sandbox must be able to reach your tracing backend, so allow that destination in the firewall. The same two prerequisites apply to the Python and Go workers. With both met, tool spans show up under one `anthropic.environment.work` span per work item.